**My agent has a dozen metadata keys and I need to add one more. Should I fetch them all first and send the full set back?**

There's no need. Claude Managed Agents (beta) merges `metadata` key by key on update: a key you supply is added, or updated if it exists, and keys you don't mention remain. This Python call sets `owner` and deletes `team`, leaving the rest alone:

```python
agent = client.beta.agents.update(
    agent.id,
    metadata={"owner": "platform", "team": None},
)
```

Because omission preserves a key, the way to delete one is to set its value to `null` (`None` in Python). Array fields such as `tools`, `mcp_servers` and `skills` behave differently, since a new array fully replaces the stored one.